The beta Terraform provider for Claude Platform (`anthropics/anthropic`), launched December 3, 2026, also reached cloud platforms, with a scope that varied. On Claude Platform on AWS and on Claude Models on Google Cloud (Anthropic managed), many of the provider's resources could be managed. On Claude Managed Agents on Amazon Bedrock, the manageable resources were agents, memory stores, and memories.